The privilege-log-review skill in Anthropic's claude-for-legal litigation-legal plugin gives examples of uncertain calls, where the privilege designation is kept and flagged for the attorney. They include in-house counsel doing both legal and business work, where the dominant-purpose call belongs to the attorney; a third party whose presence may fall within privilege (common interest, agent) or may waive it; mixed legal and business documents, which might be partially redacted, fully withheld or produced; pre-litigation work product, since "reasonable contemplation of litigation" is fact-specific; and waiver risk arising from an ambiguous history of later sharing.